New hires at a ticketing company ask a Claude-based assistant about the codebase. Asked what a refund module does, it sometimes answers from the filename without opening the file.

Current Claude models, such as Claude 4.6 and later, are less prone to hallucinations (ungrounded claims) in agentic coding. To reduce them further, add Anthropic's sample block to the prompt:

```text
<investigate_before_answering>
Never speculate about code you have not opened. If the user references a specific file,
you MUST read the file before answering. Make sure to investigate and read relevant
files BEFORE answering questions about the codebase. Never make any claims about code
before investigating unless you are certain of the correct answer - give grounded and
hallucination-free answers.
</investigate_before_answering>
```

The block directs Claude to read the named refund file and other relevant files first. It permits claims without investigation only when Claude is certain of the correct answer.